**Showing folder, model and context usage from PowerShell**

To see the current folder name, the model name and the context percentage in Claude Code's status line using PowerShell, the script needs three values from the JSON session data that Claude Code sends on stdin. They are `cwd`, `model.display_name` and `context_window.used_percentage`. Piping `$input` through `Out-String` and `ConvertFrom-Json` produces an object that exposes them, and `Write-Host` outputs the text that the bar displays.

```powershell
$input_json = $input | Out-String | ConvertFrom-Json
$cwd = $input_json.cwd
$dirname = Split-Path $cwd -Leaf
$model = $input_json.model.display_name
$used = $input_json.context_window.used_percentage
Write-Host "$dirname [$model] ctx: $used%"
```